`anthropic` and `anthropic::credentials` are two log targets of the Anthropic Rust SDK (the `anthropic` crate, public beta), which logs through `tracing`. The `anthropic` target emits `warn` for deprecated models and thinking settings, for lists that end early, and for refusal fallbacks that fail or have no state. It emits `info` for invalid response fields that did not fail the call, and `debug` for a missing tracer provider. The `anthropic::credentials` target covers failures to refresh a token, credentials that hide others, and unknown settings in profiles.